When a piece of work is shared and the whole team should be able to see it, ask Claude Tag in a Slack channel. Claude Tag, which is Claude working in Slack, picks its tools and accounts according to where the request arrives. A request made in a channel reaches the external systems that an organization admin connected for that particular channel, and the resulting actions appear under Claude's own accounts, the agent's, instead of under the requester's name.